A ski resort's app pins lift names onto its piste map using resolution-independent positions, so the developer wrote the prompt "Return bounding box coordinates between `0` and `1000`." The pins that come back are unreliable.

Requests for normalized coordinates, meaning values scaled to a fixed range rather than counted in pixels, are something Claude does not handle well. It works best with absolute pixel coordinates, requested explicitly: "Return the bounding box of each lift label as `[x1, y1, x2, y2]` (top-left and bottom-right corners) in pixel coordinates."

The app can still store its 0-to-1000 range by converting in its own code, shown here in Python:

```python
x_norm = x / resized_w * 1000
y_norm = y / resized_h * 1000
```

The divisors are the dimensions of the map after Claude resizes it to fit the model's limits, not the slightly larger padded dimensions.